A restaurant owner has always interviewed alone and hired whoever gave him a good feeling. His business partner worries that he keeps choosing people who remind him of himself, and asks what they should change before hiring a sous chef.

Two design principles in the interview-prep skill speak to this. The skill belongs to the human-resources plugin in Anthropic's GitHub repository anthropics/knowledge-work-plugins, and it guides Claude in creating structured interview plans. It recommends a diverse interview panel on the grounds that "Multiple perspectives reduce bias". It also calls for candidates to be scored, with the instruction "Use rubrics, not gut feelings". A rubric here is a rating scale with clear descriptions of what each level looks like.

Following the skill, the owner would bring other interviewers onto a panel and have them rate each applicant against a written rubric.